Which partner driver fits depends on where Claude has to work. For navigating, reading, and interacting with webpages through the beta browser toolset in Anthropic's Python and TypeScript SDKs, the choices are Browser Use, the Browserbase Stagehand driver, and E2B. For desktop work, where Claude receives screenshots and uses the mouse and keyboard through the beta computer toolset, the choices are Daytona and E2B. Only E2B appears in both groups.